Asana AI Teammates are the AI agents that work inside a team's workflows in Asana, an agentic work management platform. Asana's Claude Marketplace listing states that Claude powers them. The result, in the listing's words, is that "agents can reason through multi-step work inside your team's workflows." The listing names Claude without specifying a model version.